Storage for a furniture retailer's flagged-content review is ready: an S3 bucket and a KMS key exist. The vendor of the retailer's product-description generator, which serves Claude through Amazon Bedrock, now has to tell Bedrock where retained prompts and responses should go, and an engineer is hunting for an account-wide setting.

Enterprise Frontier Safeguards (EFS), which keeps retained prompts and responses in storage that the customer controls, expects the bucket and key on each end customer's Bedrock project, not on the AWS account. The command takes the key's ARN, the bucket's ARN, and the ID of the account that owns the bucket:

```bash
aws bedrock put-project-data-retention-storage \
  --project-identifier "$PROJECT_ID" \
  --model-provider anthropic \
  --storage-destination customer_managed \
  --storage-configuration "kmsKeyArn=arn:aws:kms:us-east-1:111122223333:key/1234abcd-12ab-34cd-56ef-1234567890ab,s3BucketArn=arn:aws:s3:::amzn-s3-demo-bucket,s3BucketOwner=111122223333" \
  --region us-east-1
```

The vendor runs it again, with the matching project ID, for every end customer it onboards to EFS.